Can an MCP server tell from an agent token that a person approved a tool call? Not from the actor claims that self-hosted Claude Managed Agents adds. They identify the session's creator by subject, in `actor_sub`, and give the `issuer_url` of the `auth.issuers` entry used for sign-in, in `actor_iss`. Approval isn't implied by either one. To stop the server from adding these claims, change `agent_identity.actor.enabled` (`CMA_AGENT_IDENTITY__ACTOR__ENABLED`) from its default, `true`, to `false`.